**Q: Checking my understanding of Anthropic's Small Business plugin: a built skill can draft an email without stopping to ask the owner, but it has to ask before sending it. Right?**

Right. An approval gate is the point where a skill stops for the owner's go-ahead, and the plugin's skill authoring reference puts one on five kinds of action:

- **Sends:** email, message, invoice, anything a third party sees
- **Spends:** orders, payments, ad budget
- **Publishes:** posts, listings, public content
- **Deletes or overwrites:** anything not recoverable
- **Commits:** dates, prices, scope

Reading, computing, drafting and internal file creation are not gated. Writing the email falls in that ungated group, and sending it falls under the first gate.